**How many result block types must I handle for Claude's code execution tool, and can I pair them with their calls?**

Two. Shell commands produce a `bash_code_execution_tool_result` block, and file operations produce a `text_editor_code_execution_tool_result` block. Each follows a `server_tool_use` block, which records the call Claude made and has an ID of the form `srvtoolu_...`. Pair them by ID: the result's `tool_use_id` is the same string as the call's `id`.

```json
{
  "type": "server_tool_use",
  "id": "srvtoolu_01D5E6F7G8H9I0J1K2L3M4N5",
  "name": "text_editor_code_execution",
  "input": {"command": "create", "path": "new_file.txt", "file_text": "Hello, World!"}
},
{
  "type": "text_editor_code_execution_tool_result",
  "tool_use_id": "srvtoolu_01D5E6F7G8H9I0J1K2L3M4N5",
  "content": {"type": "text_editor_code_execution_create_result", "is_file_update": false}
}
```

One timing exception applies. If Claude calls one of your client tools alongside code execution, the code execution call comes back without its result, which arrives in a later response after you return your `tool_result` blocks.